A product manager has AI features planned for several very different stages of her team's work and doubts that a single model will suit them all. She wonders whether a provider that offers a set of related models has any practical benefit. GitLab, a platform for software development, deployment and security, found that it did. Taylor McCaslin, Group Manager of Product, Data Science AI/ML at GitLab, said in Anthropic's customer story: "Since we have AI-powered use cases across the entire software development lifecycle, we need an approach that enables us to choose the right model for the right use case. This makes the Claude model family approach a huge advantage for our team." GitLab chose Claude 3 models from that family to power its AI-powered Duo features.